A video captioning service has one tool that takes many minutes. During the wait, the event feed closes without any error and the client returns early. The developer's patch, retrying on everything, then loops endlessly on a wrong API key.

Claude Managed Agents streams can drop, and the server can end one with no error after several minutes without an event. A Python client for a session with async tools reconnects until the turn is over. It catches `anthropic.APIError`, re-raises status codes 400, 401, 403 and 404, and otherwise sleeps one second and reopens.

```python
while True:
    try:
        with client.beta.sessions.events.stream(session.id) as stream:
            history = [e for e in client.beta.sessions.events.list(session.id) if e.processed_at]
            for event in history:
                note_result(event)
            if any(handle(event) for event in itertools.chain(history, stream)):
                return
    except anthropic.APIError as error:
        if getattr(error, "status_code", None) in (400, 401, 403, 404):
            raise
    time.sleep(1)
```

`note_result` records finished calls; `handle` skips seen events and returns `True` at the turn's end.